**Decision guide: does the Claude bash tool fit your project?**

The bash tool (`bash_20250124`) gives Claude a way to request shell commands. Four questions help determine whether it suits an application.

**Is the task shell work?** Good matches include running builds, tests and development tools, and automating a system through scripts and file management. Processing files, running analysis scripts and managing datasets also fit, as does preparing an environment by installing packages and configuring it.

**Can you run the commands yourself?** You have to, because this is a client tool, one executed on your side. Claude's part ends at producing a `tool_use` block with the command. Your application owns the bash session, runs the command there, and reports the output in a `tool_result` block.

**Is it offered where you call Claude?** The tool has stable status on each of these platforms:

| Platform | Status |
| --- | --- |
| Claude API | stable |
| Amazon Bedrock | stable |
| Amazon Bedrock (bedrock-runtime) | stable |
| Claude Platform on AWS | stable |
| Claude Models on Google Cloud (Anthropic managed) | stable |
| Claude Models on Google Cloud (Google managed) | stable |
| Microsoft Foundry | stable |

**What is its ZDR status?** For zero data retention (ZDR), the bash tool is listed as eligible, being a client-side tool that runs in your environment. The eligibility has a condition: restrictions apply to Covered Models, so check those restrictions against the model you plan to use.